A dashboard that plots Claude usage over time needs rows in time order, and bucketing alone doesn't supply that: the beta Usage and Cost Analytics API ranks rows by size across the whole range by default. Two settings are required, `time_bucket_width` to create buckets and `order_by=time` to return them in sequence. The sequence starts at the most recent bucket, or at the earliest with `order=asc`, and bigger rows precede smaller ones within a bucket. In the Python SDK:

```python
rows = client.beta.organization.analytics.usage.list(
    starting_at="2026-09-01T00:00:00Z",
    ending_at="2026-09-08T00:00:00Z",
    time_bucket_width="1d",
    order_by="time",
)
```